Server-side classifier review is the Claude Code topic behind two dated notices about the safety check in auto mode. One reads `Auto mode's built-in safety check ends by <date>`, and the other reads `Starting <date>, auto mode will require server-side safety checks`. Both can appear from Claude Code v2.1.348, and `<date>` is a placeholder for the date shown in the actual message.